**No Customer.io account yet. Must I sign up before connecting Claude?**

You don't have to sign up beforehand. The Customer.io plugin's listing in the Claude marketplace addresses newcomers directly: "New to Customer.io? Create your account while you connect." In other words, according to the listing, someone who has never used Customer.io can create an account during the process of connecting Claude to it. The plugin makes that connection with the official Customer.io MCP connector, and its listing is at claude.com/marketplace/plugins/customer-io.